While reading through one of Anthropic's role packages, a bookkeeper notices two kinds of content. Some of it seems to apply without being asked for, and some has to be typed in. She wants to know which is which.

In the anthropics/knowledge-work-plugins repository these are skills and commands. Skills encode the domain expertise, best practices and step-by-step workflows that Claude needs to give useful help, and Claude draws on them automatically when relevant. They live in a plugin's `skills/` folder.

Commands are explicit actions that the user triggers, and they live in `commands/`. Two examples are:

```
/finance:reconciliation
/product-management:write-spec
```

The difference is who starts the action. With the finance plugin installed, its skills come into play on their own when relevant, while `/finance:reconciliation` is something she triggers herself.